# Consistent contract review with Claude Projects

Claude understands contract terms and their business implications, which allows it to review an agreement as a legal team would. It points out risks, proposes edits that protect you, and explains the consequences of the wording in plain English so that you can negotiate with confidence. A company that signs many agreements has a further requirement: each review should apply the same standards as the last one.

Projects meet this requirement. A Project in Claude holds two kinds of material. The first is uploaded context, and the second is a set of instructions that Claude follows in each chat within the project.

For contract work, the uploaded context consists of your contract standards, your deal-breakers (terms you will not accept), and your review criteria. These are uploaded once. Claude remembers them for every future contract review inside that project, with no need to re-explain them. The scope is the project itself, so new reviews should be started there.

Instructions serve as standing rules for how a review is done. Two examples are:

- "always flag unlimited liability clauses"
- "prioritize payment terms in your analysis"

Consider a team that buys software from several vendors over a year. It creates one Project, uploads its standards and deal-breakers, and sets both instructions above. When a new agreement arrives, the reviewer opens a chat in the project and shares the contract, and Claude applies the stored criteria and rules.

The same arrangement works for any recurring workflow where Claude should keep to consistent standards, follow a specific approach, or retain important context.